An application with an unusual usage pattern could be among the few affected by a minor release of the Anthropic Python SDK. The `anthropic` package generally uses Semantic Versioning (SemVer), yet a backward-incompatible change is allowed into a minor version if nearly all users are expected to see no real effect from it. The exception covers changes that aren't expected to impact the vast majority of users in practice.